**Troubleshooting: passing `system=None` to the Claude API in Python**

**Situation.** A helper function takes an optional system prompt, meaning a plain string that guides how Claude responds, and forwards it to every request. Calls that supply a prompt are valid, while calls that leave it out are not.

```python
def chat(messages, system=None):
    message = client.messages.create(
        model=model,
        max_tokens=1000,
        messages=messages,
        system=system
    )
    return message.content[0].text
```

**Cause.** The `system` parameter of `client.messages.create` is where the prompt string belongs, beside `model`, `messages` and `max_tokens`. When the caller of this helper gives no prompt, the default value is forwarded and the request contains `system=None`. The Claude API does not accept `system=None`. A request with no system prompt has to leave the parameter out altogether.

**Fix.** Collect the arguments that are always needed in a dictionary, add the `system` key only when a prompt was provided, and unpack the dictionary into the call:

```python
def chat(messages, system=None):
    params = {
        "model": model,
        "max_tokens": 1000,
        "messages": messages,
    }
    if system:
        params["system"] = system
    message = client.messages.create(**params)
    return message.content[0].text
```

The function signature can keep `system=None` as its own default, since that value now stays inside the helper and never reaches the API. Taking the prompt as an argument also makes the function more reusable than a version with the prompt hard-coded.

**Check.** Both call styles should now work. `answer = chat(messages)` sends a request with no system prompt, and `answer = chat(messages, system=system)` sends one with the string stored in `system`.